Some events involving a linked organization's members belong to the Claude Enterprise parent organization, with sign-ins and group changes as examples. These go unrecorded while the parent keeps its Compliance API off, even when the linked Claude Console organization has the API on through Enterprise Frontier Safeguards. Two things change if the parent enables it. All linked organizations begin to have activity recorded, and a key for the parent gains the ability to read the safeguarded Console organization's activities, earlier entries included.